How can you complete an OAuth sign-in to the Claude API when the machine running `ant` (Anthropic's command-line tool) is a remote box with no browser installed? The CLI can hand you the authorize URL as text. You finish the authorization at that URL, get a code, and enter the code into the waiting terminal session. Adding `--no-browser` to `ant auth login` turns on this print-the-URL, return-the-code behavior.